**Required input and disambiguation in estate-and-tax-brief**

estate-and-tax-brief, a skill in Anthropic's Claude for Financial Advisors plugin, has one required input: the household name. If the name is missing, the skill tells Claude to ask for it before doing anything else. A disambiguation rule follows. Claude is instructed to confirm the household before pulling anything, to show the candidates and ask which one is meant when more than one household matches, and never to proceed on a name match alone.